A new hire inherits a museum audio-guide generator that calls Claude with AWS credentials. He opens the Amazon Bedrock console to manage it, then hears from finance that the charges come through AWS Marketplace.

Billing for Claude API usage through AWS Marketplace points to Claude Platform on AWS, so he is looking in the wrong console. That offering is operated by Anthropic and managed in the Claude Console and the AWS Console. The Claude Console lives at `platform.claude.com`, and for this offering it is accessed through the AWS Console.

Claude in Amazon Bedrock is a different product. It is an AWS-native service, billed as AWS service usage and managed in the Amazon Bedrock console. To administer the audio-guide project, he should begin in the AWS Console and enter the Claude Console from there.